**Schema note: one table for local and remote Compliance API sessions**

A database table that stores both kinds of Claude Enterprise session from the Compliance API needs some optional columns. Local sessions run on users' machines or in Claude add-ins, and remote sessions run in the cloud.

| Metadata | Local | Remote |
| --- | --- | --- |
| Comes from | List and retrieve endpoints | List endpoint |
| Owner | `user.id` and email address | Yes |
| Organization | Yes | Yes |
| Workspace | Yes | Not among the listed metadata |
| `product_surface` | Yes | Yes |
| Times | `created_at`, `updated_at` | Timestamps |
| Status | None | Yes |
| `scheduled_task_id` | Not among the listed metadata | Yes |

**Status must be optional.** A local session has no `status`.

**The task column is for Cowork.** When a Cowork scheduled task runs in the cloud, the run becomes a remote session owned by the task's owner, and `scheduled_task_id` names the task that started it. Claude Code cloud scheduled tasks differ: every run is a Claude Code cloud session, which the session endpoints usually don't return. A run that belongs to a project in the new projects experience (beta coverage) can be returned; the `project_ids[]` filter is the relevant parameter.

**Skip the binary column.** Raw file bytes never come back. A local transcript replaces each image, PDF, or other binary or structured block with a placeholder `text` block such as `[image content not shown]`, with `truncated` set to `true`. A remote transcript drops non-text blocks altogether, so placeholder handling is needed only for local rows.

**Cost columns need another feed.** Session transcripts have no token usage, cost or latency. The Claude Enterprise Analytics API supplies token usage and cost.